**Q: Our own site's pages disagree on business details. Is there a skill for that in SEO Toolkit & AI Visibility - Automations.app?**

There is: `ai-entity-fact-reconciliation`. Per the plugin's listing in the Claude marketplace, it reconciles verified business facts across owned pages used by AI systems. The scope is pages the business owns, and the facts in question are verified ones. Five inputs are listed for the skill: the approved business identity, URLs, policies, product facts and page snapshots. If two of your pages describe the same product differently, their URLs and snapshots, together with the product facts, are the kinds of input it expects.